Triple Whale, an ecommerce company that builds Claude-powered analytics agents, describes the problem it addresses as fragmented data. According to the company, brands struggle with data spread across multiple platforms, which hinders a true understanding of the entire business and their ability to decide with confidence. Anthony DelPizzo, Director of Product Marketing at Triple Whale, said: "Our founders faced these challenges running a brand firsthand, and, since our origin, believed AI would be the unlock to solving them."